A customer's payment has been flagged, and the investigator assigned to it needs several answers: where the customer's verification stands, what happened to the record over time, and whether any screening case or fraud link exists. He asks which of these Claude can look up for him.

The Sumsub integration for Claude, which pulls live data from a connected Sumsub account, includes six applicant lookup tools:

```
applicant_list
applicant_get
applicant_status_get
applicant_timeline_get
applicant_aml_case_get
applicant_fraud_network_list
```

It also has two transaction tools:

```
transaction_get
transaction_list
```

Going by the names, status and history correspond to `applicant_status_get` and `applicant_timeline_get`. The AML (anti-money-laundering) screening case corresponds to `applicant_aml_case_get`, and fraud networks to `applicant_fraud_network_list`. The payment itself falls under the two transaction tools. Sumsub's Claude marketplace listing says that users pull this data in plain language, so he can put his questions in ordinary sentences.